**Approving Microsoft 365 actions yourself**

If you want to see and approve what Claude sends or changes through the Microsoft 365 connector, switch to Manual or give the tool the "Always ask" permission, if that choice is offered. Otherwise there is a mode where such actions may go through with no prompt, stopping only when your organization requires approval or an automated check judges them risky. Risky actions can slip past that check. The mode that behaves this way is called "Automatically approve."